**Showing your organization's text above the message box**

An administrator who wants users to see something like "82% of $500 used this month" right above the message box in Claude Desktop on third-party (3P) writes a program that prints that text and installs it on each user's device. Claude Desktop runs the program and puts its first printed line above the message box, in both the Claude tab and the Code tab. This feature is called the status line. It is turned on with the `sessionStatusLine` key on version 4.4212.0 or later.